Delta colours in a hillclimb eval report assume by default that a larger score is the good outcome. For a criterion where shrinking numbers mean progress, such as a measure of wordiness, that assumption points the wrong way. The direction is set per metric in the hillclimb/v2 `state.json`: put `"lower"` in place of the default `"higher"` in the `better` field of that `Metric`.

```json
{ "id": "wordiness", "kind": "float", "better": "lower" }
```